**Q: Total beginner question. HR keeps a spreadsheet of staff and wants it to drive who's in our claude.ai workspace for the company. Is there an API for that, or is it click-only?**

There is an API. A Claude Enterprise (claude.ai) organization can manage its people through the user management endpoints of the Admin API. They cover five things: members, invites, groups, group membership and custom roles. A sync job can invite people, change roles, remove members, and create groups or edit who belongs to them. Custom roles are the exception, because the API can only read them.

Check which type of organization you have first. Of these endpoints, a Claude Console (Claude Platform) organization gets only the member and invite ones. Groups, group members and custom roles are limited to Claude Enterprise.